On a message thread in the Claude Messages API, the thread may contain an async tool call that the continue request's own `messages` don't include. A late result for it, meaning one sent after the call's first result, belongs in that request's first message ahead of any text. A mistyped `tool_use_id` also leaves a result unmatched and has to be corrected. Both are cases of a non-first result matching no async call in `messages`, reported as the 400 error "unexpected `tool_use_id` found in `tool_result` blocks".